**Q: Is it true that the supplier RFQ skill in Claude for Manufacturing puts most of its effort into the request itself rather than the bids?**

Yes. The `supplier-quote-request` skill states its principle directly: "The quality of the package determines the quality of the bids." According to the skill, a vague RFQ (request for quote) produces defensive pricing, incomparable responses and a second round of questions that costs two weeks. Most of its work is therefore making the package complete. When it cannot complete the package, it says precisely what is absent, listing everything missing along with where each item should have come from.